**Q: I never signed up for Claude. Can I still tag it in our team's channel, and who covers the work?**

By default, yes, you can tag it. With Claude Tag, a person does not need a Claude account to tag Claude in a channel, and the work is covered by the organization. The tools connected to the channel work the same for everyone who asks there.

A Claude account matters for a different feature, personal connectors. Those are tools like a calendar or inbox that a person sets up in their own Claude account, and Claude can use them for that person's requests where the feature is available to the organization.